**Troubleshooting usage numbers and errors with four Claude prompt cache breakpoints**

These entries apply to Claude Messages API requests that set `cache_control` breakpoints on four segments in order: tool definitions, static instructions, retrieved (RAG) documents, and the final user message of the conversation.

**`input_tokens` is close to 0 although the prompt is large.** This is expected. The field counts only tokens located after the final breakpoint, and almost nothing follows the last user message. The remaining tokens appear in the two cache fields.

**The first request shows `cache_read_input_tokens` of 0.** No entry existed yet, so there were no hits. That request writes all four segments, and their combined size appears in `cache_creation_input_tokens`.

**It is unclear what a healthy follow-up looks like.** Suppose the request adds one user message and shifts the fourth breakpoint to it. The write count then equals that message plus the preceding assistant turn, the read count equals the tools, instructions, documents and earlier conversation, and `input_tokens` remains near 0.

**Reads dropped on a follow-up request.** Look for content that differs from the previous request. A modification invalidates its own segment and all later ones, while those ahead of it survive. New RAG documents leave two segments reusable, the tools and the instructions. A changed conversation leaves three. A pure append keeps all four.

**A 400 error appeared after earlier content was edited.** On Claude models with preserved thinking, this can happen when the request modifies earlier content and passes thinking blocks back. For the duration of a conversation on such a model, leave the earlier content as it was and put the change in a new message.